**If I turn on `blockReadsOutsideWorkingDirectories`, won't that break my skills and CLAUDE.md, since they sit in my home folder?**

They keep working. The Claude Code setting `permissions.blockReadsOutsideWorkingDirectories` (v2.1.257 or later) makes Claude's file tools refuse reads outside your working directories, but it exempts files that Claude Code itself depends on. Your skills, plugins, rules, agents and commands remain readable, and so does the `CLAUDE.md` memory file under `~/.claude/`. You don't have to add those as working directories to preserve them. Other outside paths are what get denied to `Read`, `Grep`, `Glob` and `LSP`, and for those Claude will ask you to use `/add-dir`.